**Q: My server has several similar tools. How can a docstring signal which one fits a request, and what failures to expect?**

The sample `search_users` docstring in the Python MCP server guide of Anthropic's mcp-builder skill handles this in two parts. Under Examples, "Use when" lines map natural-language requests to parameter values, and "Don't use when" lines name the sibling tool to call instead:

```
- Use when: "Find all marketing team members" -> params with query="team:marketing"
- Don't use when: You need to create a user (use example_create_user instead)
```

Under Error Handling, it notes that the Pydantic model handles input validation errors. It then lists the returned messages: "Error: Rate limit exceeded" for a 429 status, "Error: Invalid API authentication" for an invalid API key (401), and "No users found matching 'query'" when nothing matches.